A developer who holds AWS or Google Cloud credentials can retrieve Managed Agents sessions through the matching cloud platform. With AWS credentials, the request is SigV4-signed and sent to an `aws-external-anthropic` host, which is Claude Platform on AWS. With Google Cloud, an access token from `gcloud` goes to `claude.googleapis.com`, which is Google Cloud (Anthropic managed). The address and the authentication method differ between the two, but both paths end in `/v1/sessions` and both reach the same operation, the Claude API's beta List Sessions endpoint.